**Does AWS's default storage count as Enterprise Frontier Safeguards?**

*I assumed that Bedrock supplies storage by default and that bringing our own bucket is an optional extra for EFS. Have I got that right?*

That's a misreading. Your own Amazon S3 bucket is the thing that makes Enterprise Frontier Safeguards (EFS) live on Amazon Bedrock. During the period before you connect one, Bedrock does hold copies of the prompts that you send and the responses that come back, and it puts them in storage that AWS manages. That arrangement is not EFS, and an `enabled` status in Bedrock doesn't change this. Keep in mind too that EFS on Bedrock is a beta, so direct any questions about data retention there to AWS.